**Claude Managed Agents plus IP allowlisting: what's covered?**

The endpoints are covered, and the agents themselves are not. In a Claude Platform organization, the IP allowlist (beta) applies to requests sent to five Claude Managed Agents endpoints: Agents, Sessions, Environments, Vaults, and Memory stores. It applies to calls made with an API key and to calls made with a Workload Identity Federation token.

For example, a script that calls the Sessions endpoint from an address outside your allowed ranges is rejected. The allowlist has no effect on networking inside the Claude Managed Agents runtime, so it does not control where a running agent connects.